A loop that calls Claude many times to finish one task pays a wait on every round. Information the application already has can be fetched up front, each call can return more, some steps can become ordinary code, and programmatic tool calling can be used. On the Claude API these four are agent-loop efficiency levers. Watch what the user sees, since prefetching may delay the first output, and watch the input token count, which grows with larger pages.